**Claude Desktop diagnostic log says `no_verdict`, reason `other_tool_use_ids`. Meaning?**

The model provider behind your LLM gateway did send verdicts, which are its decisions on Claude's actions in Auto mode, but they arrived under IDs that match none of the actions in the response. The fix is on the gateway side: return the provider's `tool_use` IDs unchanged. The `id` of each `tool_use` content block appears in the `content_block_start` events of a streamed response, or in the `content` array of a non-streaming response, and the gateway needs to pass it through in both places. To test again, start a new session, because a session writes each kind of `cli_api_auto_mode_server_check` line only once.